Forty Claude workers are checking a weather service's sensor parsers when the build machine reboots. Thirty had finished, and starting again would pay for all forty. Anthropic's orchestration mode example in Python avoids that with a content-addressed journal, a local JSON file that stores each result under the SHA-256 hash of the prompt that produced it. Before a subagent is dispatched, the `journaled` helper looks the hash up:

```python
key = hashlib.sha256(prompt.encode()).hexdigest()
cached = _load_journal().get(key)
if cached is not None:
    return cached
result = compute()
```

`_load_journal()` reads the file, and `compute` runs the subagent, whose result is then saved. The fan-out calls it as `journaled(prompt, lambda: run_subagent(model, prompt))`. On a rerun with the same prompts, the thirty recorded results come from disk and only the ten unfinished subtasks are recomputed. Deleting the journal file starts fresh.